**Q: My MCP server needs the user to authorize a third-party service through OAuth. Should I just put the credential fields in an elicitation form?**

URL mode is the fit for that flow. Elicitation in the Model Context Protocol (MCP), the feature that lets a server request input from the user, has a form mode and a URL mode.

In form mode, the client itself collects the user's data. In URL mode, the server provides a URL for the user to open. The interaction happens out of band, and its data never passes through the client. That property makes URL mode suitable for sensitive flows such as credential entry or third-party OAuth authorization. In protocol version 2026-07-28, your server may use URL mode only if the client declared support for it in the request's `elicitation` capability.